**Q: Is there something in the Claude marketplace for connecting Claude to Gainsight?**

Yes. The Claude marketplace has a listing called Gainsight (CS), at claude.com/marketplace/plugins/gainsight-cs, which connects Claude directly to Gainsight CS. Its tagline is "Query, write back and automate with real-time CS data." The three verbs in that tagline match the listing's description: asking questions about customer data, writing changes back to Gainsight, and running automated workflows on that data. The listing page has an "Add to Claude" button.